**Q: Is the table the whole deliverable from `/claim-chart`, or does more come after it?**

Five items follow the markdown table under the `/claim-chart` skill in Anthropic's claude-for-legal Litigation Counsel plugin. First come defenses and thresholds: invalidity, indirect and willfulness flags in patent mode, or affirmative-defense flags and pre-pleading Iqbal/Twombly flags in civil mode. Second is the gap list in civil mode or the needs-evidence list in patent mode, which the skill marks as "the priority output." A summary titled "What cuts which way" comes third and names the strongest and weakest elements. The last two items are a conclusion line and a note on citation verification.